Sending a `user.message` is one way to get the primary thread's agent moving again in a Claude Managed Agents (beta) session, and another thread's report has the same effect. The need arises when that agent is waiting on a child thread that never reported back, since it begins no new turn until something else arrives. The missing report is a consequence of `user.interrupt`: an interrupted child skips the report it would send at the end of a turn.